Multiple deployments of a single Claude model are allowed in Microsoft Foundry, each under a different name. Their purpose is to let you manage separate configurations or separate rate limits for the same underlying model. Since the `model` parameter of an API request takes the deployment name, each request selects which of the deployments it reaches by the name it passes.